**My old notes say Claude Code trims every MCP tool description at 2,048 characters. Still accurate?**

Your notes describe older versions, and two things have changed. Before Claude Code v2.1.296, the shorter limit was 2,048 characters. Before v2.1.295, that shorter limit also covered all tool descriptions, even for tools loaded through tool search, the feature that defers MCP (Model Context Protocol) tool definitions until Claude needs them.

The defaults now are 4,096 characters for server instructions and for the description of a tool that loads upfront, and 16,384 characters for the description of a tool loaded through tool search. Claude sees only what comes before the cut, so critical details still belong near the start.